`tags.claude_apps` holds chat and session tag values in reports from the Usage and Cost Analytics API on Claude Platform (beta, header `analytics-usage-cost-2026-08-24`). If it is `null` on every row, three checks apply. First, the request must group by the tag, in this form:

```
tags.claude_apps[<key>]
```

Second, the code must read the value from `claude_apps`, spelling the tag key as it's stored. Third, the tag must be allowed on chats and sessions.